**Creating a Claude skill**

A Claude skill, meaning a repeatable workflow taught to Claude, can be created in several ways, as Anthropic described on December 18, 2025. A user can describe what they want and have Claude help build it, or can write the instructions directly. For complex workflows there are two further routes: uploading skill folders, or using the skill-creator. Anthropic presented these options as making skill creation simpler.